**Digests for an MCP tunnel release**

The chart, gateway, and client digests identify the three artifacts in a Claude Enterprise MCP tunnel release, and each one begins with `sha256:`. Copy them, along with the chart version, from the MCP tunnel releases page. The registry is the wrong place to look, since older releases are signed too and pass the signature check. Once copied, the version and digests replace the placeholders in the verification command and in the install commands that follow it.